**Q: I want to change the schema of comment-tracker.yaml. Since gap-surfacer backs the comments command, that's the skill I need to update, correct?**

Not correct. In the regulatory-legal plugin of Anthropic's claude-for-legal repository, the gap-surfacer skill does not read or cross-reference that file. It lives at `~/.claude/plugins/config/claude-for-legal/regulatory-legal/comment-tracker.yaml`, as a sibling of `gap-tracker.yaml`, and the comments skill owns it.

Two skills write to it. The reg-feed-watcher skill logs NPRMs (notices of proposed rulemaking) automatically, and the comments skill tracks comment decisions that users initiate. Those two are the actual consumers, and gap-surfacer's instruction is that anyone modifying the comment-tracker schema must update both of them.